While cleaning up a call-center agent-assist tool, a developer finds a boot routine that sends the long product prompt to Claude, allows a reply of one token, and throws that token away. A comment says only "makes first call faster."

This is the older `max_tokens: 1` workaround for filling the prompt cache. On the Claude API, a pre-warm with `max_tokens: 0` replaces it. No single-token reply comes back to discard, no output tokens are billed, and the request's intent is unambiguous. The response has `content: []`, `stop_reason: "max_tokens"` and a `usage` block; the normal cache-write charge still applies on `cache_creation_input_tokens`.

Change the value to 0, delete the discard logic, and keep `cache_control` on the shared system prompt. Also check the routine for `stream: true`, `thinking.type: "enabled"`, `output_config.format` or a `tool_choice` of `{"type":"tool"}` or `{"type":"any"}`, since `max_tokens: 0` rejects each with an `invalid_request_error`.